A front-end developer who writes web apps all day and rarely touches Python sees that a workshop about company filings depends on a Python library, and he wonders which language he will be editing. In the Research Desk workshop, part of Anthropic's anthropics/cwc-workshops repository, the app is built with Next.js and TypeScript.

The only Python in the system is `edgartools`, the library that reads SEC filings, and it runs inside the agents' sandbox. That sandbox is a Claude Managed Agents cloud container with `edgartools` preinstalled. The web console lives in `src/`, with server files such as `src/lib/orchestrator.ts` and `src/lib/analysis.ts`. The listed requirements for running the app are Node.js 22+ and an Anthropic API key with Managed Agents access.